# Exercises: replacing keys for your own Claude Managed Agents workers

**Setting.** You host Claude Managed Agents on Kubernetes and run five worker processes of your own that poll environment `env_01595EKxaaTTGwwY3kyXdtbs` with a key that you created. You manage it with the admin CLI `cma-server-admin`.

**1.** The key was created 340 days ago. What is the server logging?

*Answer.* Environment keys last 365 days, so 25 remain. That is inside the last 30 days, when each request that uses the key produces a warning starting `environment key is within 30 days of expiry`.

**2.** Your machine reaches the server directly at an address held in `$SERVER_URL`. Write the command that creates the replacement.

*Answer.* Pass that address as `-base-url`. The port-forward is needed only for `http://127.0.0.1:8400`.

```bash
echo "$ANTHROPIC_API_KEY" | ./cma-server-admin mint-key \
  -base-url "$SERVER_URL" -env env_01595EKxaaTTGwwY3kyXdtbs -key-file -
```

**3.** Which key does each variable hold: `ANTHROPIC_API_KEY` and `ANTHROPIC_ENVIRONMENT_KEY`?

*Answer.* The first holds the server API key, which is piped to the CLI through `-key-file -`. The second is set on each polling process to the newly minted key, and the process is then restarted.

**4.** A script discards standard error from `mint-key`. What does it lose?

*Answer.* It loses the new key's ID and expiry.

**5.** Four of the five workers have restarted with the new key. Can you revoke the old one?

*Answer.* Not yet. The fifth would receive a `401` error and give up the session that it was serving. Once all five have moved, find the old key's ID with `list-keys`, using the same three flags, and pass it to `revoke-key` as `-key-id`. An ID looks like `etok_01AbCdEfGhIjKlMnOpQrStUv`.